Every spring, an online tax-form helper for freelancers faces a filing-season surge. Its company holds a capacity commitment with Anthropic that it uses with Claude Opus 4.8, and the engineering manager expects the arrangement to follow the traffic when the app changes its model ID to `claude-opus-5-6`.

That commitment is Priority Tier, and Claude Opus 5.6 doesn't support it. The point matters to any organization with a Priority Tier commitment that is migrating from Claude Opus 4.8, 4.7, 4.6, 4.5 or 4.1.

The manager has to plan capacity for Claude Opus 5.6 separately, without counting on the commitment. One input to that plan on the Claude API: Claude Opus 5.6 shares its rate limits with Claude Opus 5.5 and has its own ramp limit, so heavy traffic should be moved over gradually.